Which part of each tech news article gets turned into a vector in the Claude and MongoDB RAG notebook (Claude Cookbook, March 2024)? It is the `description` field. The Python notebook passes each description in the pandas DataFrame `combined_df` to `get_embedding`, its helper that requests a VoyageAI embedding. The returned vectors are saved in a newly created column named `embedding`:

```python
combined_df["embedding"] = combined_df["description"].apply(get_embedding)
```